**My `ant` login expired for the Ruby gem. Should I just switch to an API key?**

*`ant auth status` shows an `expires` time in the past, and the `anthropic` gem gives me 401s from the Claude API. I figure the login is dead and a key is the fix.*

Keep the login. The sign-in is still good; the trouble is that the `anthropic` Ruby gem, through at least version 2.22.0, reads an `ant auth login` sign-in without ever renewing it. The `ant` command-line tool can do the renewal, so run:

```bash
ant models list
```

That command renews the sign-in, and you can then retry your Ruby script. Only when `ant models list` itself fails do you need to sign in afresh:

```bash
ant auth login
```

Neither path requires moving to an API key.